**If we've analyzed three of our five design options, trade-study-report leaves the other two as gaps instead of estimating them, right?**

Right. For the case where analysis results exist on only some options, the trade-study-report skill in the Claude for Manufacturing plugin gives Claude three instructions: score what is analyzed, report the gap for each unanalyzed option, and "never impute a score" to fill it in. Imputing means supplying an estimated value where a real one is missing. In your example, the three analyzed designs get their scores, and each of the two remaining designs is reported individually as lacking analysis results. Claude is not to invent numbers to complete the table.